An engineering manager is skeptical about letting an agent repeat a task unattended. His objection is that a method which sometimes produces bad results seems like a poor basis for team work, and he asks why anyone would accept that.

The help command of the Ralph Loop plugin for Claude Code, in anthropics/claude-plugins-official, addresses the point directly. It says that the Ralph Wiggum technique, the loop-based method the plugin implements, is described as "deterministically bad in an undeterministic world". According to the help command, the failures are predictable, and that predictability enables systematic improvement through prompt tuning. Since the loop feeds Claude the same prompt on every iteration, the prompt is the thing his team would adjust when a run goes wrong in a recognizable way.